**Sprint lifecycle in the Canopy build plan**

The Canopy build plan (`prompts/canopy/BUILD_PLAN.md` in Anthropic's archived repository anthropics/riv2025-long-horizon-coding-agent-demo) defines a lifecycle for sprints in Canopy, a JIRA-like project management app. A sprint is created with a name, a goal and optional dates. Starting it activates the sprint and sets its start date. Completing it moves incomplete issues to the backlog or to the next sprint, and sprint velocity is auto-calculated at that point. Deleting a sprint moves all of its issues to the backlog.